Model gateways, resold API access, and agent or app builders are promptable offerings on Claude Platform, which classifies products built on Claude as promptable or non-promptable by what end customers can do. With a model gateway or resold API access, end customers send their own prompts and Claude's responses are passed through to them. With an agent or app builder, end customers write instructions for agents of their own and get back whatever those agents produce.